**Limiting which workflows an agent may run**

Nadia's repository holds saved workflows for review, deployment, and release. Her pull-request bot, written with the Claude Agent SDK in Python, should use only the review one. She was about to copy that folder into a separate directory.

The `skills` option handles this. Skills are markdown files of knowledge and invocable workflows, and the option controls which ones the main agent can invoke. It accepts `"all"`, a list of skill names, or `[]` to disable all of them.

```python
options = ClaudeAgentOptions(
    setting_sources=["project"],
    skills=["code-review"],
    allowed_tools=["Read", "Grep", "Glob"],
)
```

Here `code-review` is the name of Nadia's own skill. One condition applies if she later passes a `tools` list as well: that list has to include `"Skill"`, so that Claude can invoke skills. TypeScript takes the same three forms of `skills`.